**Does the Zoom plugin for Claude have any example app ideas for macOS? I'm just getting started and want to see what people typically build.**

Yes. The Zoom plugin, a partner-built Claude plugin in the GitHub repository anthropics/knowledge-work-plugins, has a Meeting SDK skill with a file titled "macOS High-Level Scenarios". It lives at `partner-built/zoom-plugin/skills/meeting-sdk/macos/scenarios/high-level-scenarios.md` and sketches three example app types. The first is an enterprise desktop collaboration app, the second is a media-rich custom meeting app, and the third is a training operations console. Each one is outlined in three short points about how the app is built, such as which meeting interface it uses or which controls it adds.